The `ramp` skill belongs to the legal-clinic plugin, titled "Claude for Law School Clinics," in Anthropic's GitHub repository anthropics/claude-for-legal. It handles semester onboarding for new law clinic students and covers clinic procedures, a walkthrough of the tools, and practice exercises before real cases. Its teaching material is what the supervising professor uploaded during cold-start setup: the clinic handbook, the filing guides and the local rules. The skill reads those documents and teaches them interactively.